`RateLimitInfo.status` gives the current rate limit status in the Python Agent SDK. `RateLimitInfo` is the state object carried by a `RateLimitEvent` message, and its `status` field has the type `RateLimitStatus`, which allows three strings: `"allowed"`, `"allowed_warning"` and `"rejected"`. A value of `"allowed_warning"` means usage is approaching the limit, while `"rejected"` means the limit was hit.

```python
RateLimitStatus = Literal["allowed", "allowed_warning", "rejected"]
```